**Q: My guess is that the recorded support-desk run in `anthropics/single-agent-loop-kit` had the answer key available, which would make it a staged demo. True?**

No. Claude Code did the work from the runbook prompt without seeing `ANSWER-KEY.md`, the file listing the verdict each subagent was built to deserve. It also did not see `single_loop/`, the folder that shows the same agent rewritten as a single loop.

The run stored in `examples/support-desk/example-run/` was made on 2026-10-08 with this setting:

```bash
KIT_MODEL=claude-opus-5
```

Each variant of the system was run with two reps, meaning two repetitions of the eval tasks, and the run finished with no harness errors.